**Where does the data behind Crunchbase MCP come from?**

Crunchbase names three inputs to the dataset that backs Crunchbase MCP, its listing in the Claude marketplace. The first is the aggregated activity of 80M users. The second is 1,000+ public sources. The third is a group of 600k+ people and partners, made up of data team members, VC partners and subject-matter experts. Crunchbase claims that its dataset is the only one to combine all three. Both the figures and the claim of being unique come from Crunchbase, which offers them as its answer to the question "Why Crunchbase?"